**Old habit: I grab the first item in `message.content` and read its text. Anthropic's Python ticket routing example does something longer. What is it doing?**

It selects a content block by type instead of by position. The expression walks through the blocks of Claude's response, stops at the first one whose `type` is `"text"`, and takes that block's `text`:

```python
summary_and_intent = next(
    (block.text for block in message.content if block.type == "text"), ""
)
```

Blocks of other types, such as `thinking` blocks, are passed over. The second argument to `next` is the fallback, so a response with no text block produces an empty string. The resulting string is what the example searches for the ticket's summary and intent. In that example the line comes after the check for a `"refusal"` stop reason.